**Which header carries a resource URI in MCP**

A resource read in the Model Context Protocol (MCP) identifies its target by URI in `params.uri`. When a client sends that request over Streamable HTTP, SEP-2243, dated 2026-02-04, has the URI copied into the same header that carries tool and prompt names, `Mcp-Name`. For the file `file:///projects/myapp/config.json`, the mirrored headers are:

```http
Mcp-Method: resources/read
Mcp-Name: file:///projects/myapp/config.json
```